Cache diagnostics, a Claude Messages API feature that compares a request with the previous one, adds a `diagnostics` field to the response. That field answers a single question: did the request change relative to the earlier request? A separate field, `usage.cache_read_input_tokens`, answers another question: did the prompt cache hit? Neither signal gives the full picture alone. Read side by side, they tell a developer where to look when prompt caching misbehaves, whether at the request's contents or at the cache entry.